**Reading `auto mode server check` lines for one session**

`auto mode server check` lines in a Claude Code self-hosted runner's log (v2.1.341 or later on runner and session) report whether auto mode's server-side classifier review reached a session. To find yours, copy the ID from the session's claude.ai/code URL and replace the `session_` prefix with `cse_`. If each matching line ends in `on`, the session reports that the review reached it:

```text
[runner:session] <session-id> auto mode server check, as the session reports it: on
```

The wording can change in any release. Self-hosted environments are in public beta on Team and Enterprise plans.